A meal-delivery company's support chat lets human agents fix typos in a customer's older messages so that the transcript reads cleanly. The backend stores the whole conversation and resends it to Claude Opus 5.6 (`claude-opus-5-6`) with each new message. Some conversations fail with a 400 error, and they turn out to be ones that an agent touched up.

The likely cause is a combination of two things. Adaptive thinking, in which the model decides how much to think, is always on for Claude Opus 5.6, and this backend returns the model's thinking blocks as part of the history. When thinking blocks are sent back, editing earlier turns can return a 400 error.

One way around it is to keep the corrected text for display only and leave the earlier turns sent to the model unedited. The "Preserved thinking" page at https://platform.claude.com/docs/en/build-with-claude/preserved-thinking explains the behavior.